**One hour per access token, one use per refresh token in Zoom Apps**

One hour is how long a Zoom Apps access token lasts. To get a new one, the app sends a POST to `https://zoom.us/oauth/token` with `grant_type=refresh_token` and its current `refresh_token`, authenticated by the header `Authorization: Basic base64(CLIENT_ID:CLIENT_SECRET)`. That refresh token works only once, and the response hands back a replacement along with the new access token. The partner-built Zoom plugin for Claude covers this under token refresh in its Zoom Apps SDK OAuth reference and warns: "Refresh tokens are single-use."